Someone who wants to produce a flowchart, a mind map, a wireframe or another kind of diagram or doc while working in Claude, and to revise it afterward, can find a plugin for that job in the Claude marketplace on claude.com. Both creating and editing are covered by its listing. The plugin is called Whimsical.